Which fields take bare text and which need a wrapper? That question stops the developer of a dive school's briefing generator, who is telling Claude in Go which ready-made presentation ability to load and keeps guessing at the struct.

Such abilities are Agent Skills, and the Anthropic Go SDK lists them in a slice of type `[]anthropic.SkillParams`. An entry sets three fields:

```go
skills := []anthropic.SkillParams{
    {Type: anthropic.SkillParamsTypeAnthropic, SkillID: "pptx", Version: anthropic.String("latest")},
}
```

`Type` takes the constant `anthropic.SkillParamsTypeAnthropic` for Anthropic's `pptx` skill. `SkillID` is an ordinary Go string, so `"pptx"` is written directly. `Version` differs: its value passes through `anthropic.String`, as in `anthropic.String("latest")`.

The slice goes into `anthropic.ContainerParams{Skills: skills}` under the `OfContainers` variant of the request's `Container` field. The dive school's request to `client.Messages.New` must also declare a code execution tool, such as `CodeExecutionTool20260521Param`, because skills depend on one.